Saving teaching materials from Claude into a MagicSchool Resource Library is the job of a connector whose marketplace listing shows a single tool. That tool is called `import_document_to_resource_library`, and it is the only entry in the tools list for the MagicSchool Connector, the import-only integration published on the Claude marketplace under the name MagicSchool AI.